**Q: Fusion isn't connected and the customer sent only a STEP file. Is rfq-to-quote stuck?**

No. When Fusion is not connected or the import fails on Path C1 (STEP, no drawing), Claude for Manufacturing's rfq-to-quote skill has three fallbacks, in order.

The first is *"C1: STEP read without CAD (unverified)."* A STEP file is text, so Claude reads the product name, the units and, where given, the overall extents and cylindrical faces' radii, citing file and entity number. Every row is labelled unverified:

```
origin: customer_step
cad_backend: none
document_integrity: not_applicable
```

A value the text does not yield is not estimated. Next comes a feature list hand-entered by the estimator (`origin: hand_entered`). Failing that, step 7, the design step, is skipped and labelled.